Fallback credit, the Claude Platform beta (header `fallback-credit-2026-07-01`) that bills a retry of a refused request on another model at cache read prices when the retry sends the refusal's token, lists ten supported models. They are `claude-fable-5-2`, `claude-mythos-5-2`, `claude-fable-5-1`, `claude-mythos-5-1`, `claude-fable-5`, `claude-opus-5-6`, `claude-opus-5-5`, `claude-opus-5`, `claude-sonnet-5-6` and `claude-sonnet-5-5`.